An integration that already archives MCP tunnels through the Claude Admin API does not break the moment the endpoint is deprecated. Calls to the beta Archive Tunnel endpoint, `POST /v1/organizations/tunnels/{tunnel_id}/archive`, keep succeeding while the migration window lasts, and removal follows the window. The successor is `/v1/tunnels` on the Claude API. Until the move is made, the older integration works with the scope `org:manage_tunnels` and this header:

```
anthropic-beta: mcp-tunnels-2026-05-19
```